**Output of `claude mcp add`**

`claude mcp add` reports back once it has registered a Model Context Protocol (MCP) server with Claude Code. Take this command:

```bash
claude mcp add --transport http claude-code-docs https://code.claude.com/docs/mcp
```

It prints a confirmation like the following:

```text
Added HTTP MCP server claude-code-docs with URL: https://code.claude.com/docs/mcp to local config
```

Beneath that confirmation comes a line beginning with `File modified:`, which shows the configuration file that the command wrote.